Planning a sprint for a sports analytics product, a tech lead lists two risks beside the ticket "compile scouting notes from many sources." One is that her small team may not have access to Claude Managed Agents' way of running many agents in phases. The other is whether such a large job runs in the foreground or the background.

Both have direct answers. The feature, called dynamic workflows, is on for every team. A workflow run executes in the background.

Being on for the team is separate from being configured on an agent. The agent still needs this setting, plus a system-prompt line that says when to start a run:

```
multiagent: {type: "multiagent_20261001", workflows: {type: "enabled"}}
```

Since the run happens in the background, the ticket should also cover how the app knows the work is done. Runs have their own `workflow_run.*` events.